Before an AI pilot is chosen, its potential business impact should be measured in specific terms, with cost reduction and time savings as examples. A team should also weigh whether the project is technically feasible, how receptive users will be or how much it disrupts processes, and what it needs in technology costs and implementation effort. Judging candidates against clear ROI in this way is the first of two critical selection guidelines in Anthropic's Enterprise AI Transformation Guide.